# Worked example: reading `/context` and `/usage` reports from the TypeScript Agent SDK

A developer wants a status panel that shows the `/context` and `/usage` reports without parsing text where that can be avoided. Sending either command as a prompt makes Claude Code reply with an assistant message, and that message may carry a structured copy of the report.

```typescript
import { query } from "@anthropic-ai/claude-agent-sdk";

async function report(prompt: "/context" | "/usage") {
  for await (const message of query({ prompt, options: {} })) {
    if (message.type !== "assistant") continue;
    const structured =
      prompt === "/context" ? message.context_usage : message.usage_report;
    console.log(structured ?? message.message.content);
  }
}
```

**Running `/context`.** The reply's `message.content` holds a markdown table. From Agent SDK v0.3.232, the same message also has `context_usage`, typed `SDKContextUsage`. Claude Code sets that field on no other assistant message, and earlier versions send the table alone, which is why the code falls back to the content.

**Running `/usage`.** The reply's `message.content` holds the report as text. The `usage_report` field, typed `SDKUsageReport`, needs Agent SDK v0.3.273 or later and appears only when three conditions all hold:

1. The session authenticates with a claude.ai credential.
2. That credential shows a known plan type or carries the `user:profile` scope.
3. The account isn't on usage-based billing.

**Trying other credentials.** With an API key, the developer gets the `/usage` text and no `usage_report`. Passing a token from `claude setup-token` as `CLAUDE_CODE_OAUTH_TOKEN` doesn't qualify the session by default either, since that token carries only the `user:inference` scope. The fallback branch handles both sessions, as well as SDK versions that predate the field.